**Can my code look up what Claude Opus 5.5 supports?**

*I maintain a config file where I type in model limits by hand. I thought that was the only way. Is there something my app can ask directly?*

There is: the Models API lets you query limits and capabilities programmatically, including those of Claude Opus 5.5. On the Claude API, that model's ID is `claude-opus-5-5`. Your app can get the information from the Models API in place of relying on values you copied into a file. For reference, the published limits of Claude Opus 5.5 are a 1M-token context window and 128K output tokens on the synchronous Messages API.